**We have internal Claude Code plugins I'd love to share across the company, but all our code lives on GitHub Enterprise Server. I heard marketplaces only work on github.com. True?**

That isn't the case. A plugin marketplace can be hosted on your GitHub Enterprise Server (GHES) instance to distribute internal tooling across your organization, and its structure is identical to a github.com-hosted one.

What varies is installation and credentials, which depend on the surface where the marketplace is added. The CLI, desktop and the `extraKnownMarketplaces` managed setting clone with the machine's git credentials. The claude.ai organization plugin settings use the GitHub App from admin setup, while claude.ai user settings use the submitting user's GitHub Enterprise connection. Cloud sessions aren't reliable for GHES-hosted marketplaces. GHES support is available on Team and Enterprise plans.